A company that runs capture-the-flag training for defenders is building a hint generator on Claude. The developer hasn't yet picked which cloud to reach Claude through, and wants both Anthropic's program for security work and a setup where the company owns the storage.

Those are the Cyber Verification Program and Enterprise Frontier Safeguards (EFS), a beta that provides Zero Data Retention (ZDR) to eligible organizations. They can be used together, but only on some platforms. That makes the platform choice the first decision: the developer should check Anthropic's list of platforms that support the combination before committing the hint generator to one. Support on one platform shouldn't be assumed to carry over to another. The rule differs for Legacy ZDR, where an organization needs a data retention exemption that covers the program.